**Q: Can I look up a Claude API service account by its name, like `ci-deploy-bot`? If not, what does the identifier look like?**

The Get Service Account endpoint, one of the Claude API's beta organization endpoints, retrieves by ID. Service account IDs begin with the prefix `svac_`, as in `svac_01SDCCSbTxrXDpWc1phhtcfK`. You supply the ID as the path parameter `service_account_id`, which is a string, so it goes directly into the URL:

```
GET /v1/organizations/service_accounts/svac_01SDCCSbTxrXDpWc1phhtcfK
```

A name such as `ci-deploy-bot` appears in the `name` field of the example response, separate from the `id` field that holds the `svac_` value. The request needs an OAuth access token with the `org:admin` scope; Admin API keys are not accepted.